# Worked example: one thinking block, several compactions

A coding agent runs on the Claude API with claude-opus-5-6, a model with preserved thinking, and sends its thinking blocks back on each request. It uses compaction (beta header `compact-2026-09-04`), in which the API summarizes messages into a compaction block. Turns that follow a block are its kept turns. They may be recent turns withheld from the compaction request or turns that came in while a background summary was being written.

**Compaction A.** The agent compacts its early messages and receives block A.

**New work.** Claude answers a further request, producing a turn T that contains thinking. Because block A was already in place, T's thinking is bound to it. Compaction A happened before that thinking existed, so it doesn't count against T's validity.

**Compaction B.** The agent sends block A and the messages after it, stopping just short of T. Block B covers the old summary together with every message that followed it in that request. T was left out, so it is a kept turn of block B.

**Compaction C.** Suppose the agent compacts once more and again withholds T. T has now been kept through two compactions, B and C.

**Which requests must qualify?** Both B and C have to run on a model with preserved thinking, since the condition reaches back to every compaction since the thinking was produced. Had B gone to a model without preserved thinking, running C on claude-opus-5-6 would not be enough. The agent avoids this by routing each compaction to claude-opus-5-6, the model its conversation uses. T's thinking then stays valid, provided B and C also meet the other conditions, such as unchanged kept messages and the same `system` and `tools`.